**Q: If I need to swap my project's failed goal for another, what steps does the Bio-Research plugin have me work through?**

The Comparable Goal Substitution framework in the plugin's Problem Inversion Strategies reference has six steps. You begin by writing down the original goal, that is, what you wanted. Second, you give the specific reason it failed. Third, you list what you can do with your current data and tools. Fourth comes generating comparable goals, with room for three options that are different from the original but related. The fifth step is an analysis of which option is most valuable. Last, you decide how to frame the new goal, which the framework treats as a communication strategy.